**After changing the access policy for the Claude Code iMessage plugin, do I have to quit and relaunch my session?**

No restart is needed. The iMessage channel plugin re-reads its policy file, `access.json`, on every inbound message, so changes made through `/imessage:access` take effect immediately. The file lives at `~/.claude/channels/imessage/access.json`.

For example, suppose you allow a new sender or switch the policy in the middle of a session:

```
/imessage:access allow +15551234567
/imessage:access policy allowlist
```

The next incoming message is handled under the updated settings. The phone number shown is a sample value, so use the real handle of the person you want to allow.